How does a server show that it really belongs to the app it claims to be? The engineer behind a museum audio-guide site is adding login with Claude accounts and has reached that question.

The site has a back end, so its OAuth app for signing in with Claude (a Beta Service) is a confidential client. The app's **Client authentication** tab in the Claude Console offers two methods, and the engineer picks one:

- **Client secret:** a value created in the Console and kept on the back end.
- **Client assertion (`private_key_jwt`):** a short-lived signed JWT that an identity provider, such as AWS, Google Cloud, or Kubernetes, issues to the back end. Sending it proves that a request to `auth.claude.com` comes from this app.

The second method requires selecting an identity provider on that tab, while the first needs no provider.